After a conversation has been summarized in the Claude Messages API, an application can leave its message list untouched or trim away the summarized messages by hand. Leaving it intact lets the API handle removal, while trimming means sending the summary block and what follows. Async tools make only the untouched list always safe, and an empty (`null`) summary also calls for the originals. Both approaches exist in beta threshold compaction (`compact_20260112`, header `compact-2026-01-12`) because the API disregards all content blocks preceding a `compaction` block it receives.